Microsoft Purview sensitivity labels, also called MIP labels, can be checked by a security team without inspecting the full file that a member uploads on claude.ai. During an Inference hooks file check, a beta for Claude Enterprise organizations, Anthropic reads the labels itself and places them in the file frame, the request sent to the organization's AI security server. The whole file travels in that frame only if **Send file content** is on, so with the setting off the server still gets the labels.